**Q: Is `IZoomVideoSDKRTMSHelper` the RTMP streaming class in the Zoom Video SDK for Windows? The names look close.**

They are different things. RTMP live streaming is handled by `IZoomVideoSDKLiveStreamHelper`, while `IZoomVideoSDKRTMSHelper` is for real-time media streams. A third class, `IZoomVideoSDKIncomingLiveStreamHelper`, covers the incoming live stream. The helper list in the partner-built Zoom plugin's Windows reference (anthropics/knowledge-work-plugins) also names `IZoomVideoSDKLiveTranscriptionHelper` for live transcription, `IZoomVideoSDKCRCHelper` as the CRC helper and `IZoomVideoSDKNetworkConnectionHelper` for the network connection. Subsessions have two entries in that list: `IZoomVideoSDKSubSessionHelper`, the subsession helper, and `IZoomVideoSDKSubSessionManager`, the subsession manager.